On her second day, a new hire is asked to find out why each helper agent in a sample project was judged the way it was, and where the code change lives. The project is the as-tool example run in anthropics/single-agent-loop-kit, under `examples/support-desk/example-run/as-tool/`.

The evidence is in `plan/inventory.tsv`, which has one row per subagent with the evidence behind its verdict. `plan/PLAN.md` holds the verdicts, the eval and its gaps, the break map, the baseline run and the one change, under "Item 4". `results/probe/` has the two conversations run before the baseline, on which the first token estimate rests. Each variant has its own results folder: `baseline/`, `v1/`, `baseline-t01-t10/` and `v1-t01-t10/`. The code change behind v1, `diagnostics` called as a tool, is `as-tool-diagnostics.diff`, and it applies to the example as it is now.